A real estate agent has a dozen weekly chores and two questions: which ones should go to Claude, and how should he ask? Two competencies of the 4D Framework for AI Fluency match those questions. (The other two are Discernment and Diligence.)

Delegation is deciding what work humans should do, what work AI should do, and how to distribute tasks between them. It includes understanding one's goals and the AI's capabilities, and making strategic choices about collaboration. He chooses to have Claude draft listings while he keeps negotiations for himself.

Description is communicating effectively with AI systems: clearly defining outputs, guiding AI processes, and specifying the desired behaviors and interactions. For each listing, he tells Claude the length and layout he wants, which features to cover first, and to ask him about any missing details.